The alts-brief skill in Anthropic's Claude for Financial Advisors plugin raises five kinds of flags about a household's alternative investments: cash needed for capital calls, the alts percentage vs. target, concentration, unfunded concentration, and stale as-of data. Every figure in the brief carries a citation to the platform it came from. The skill also has stated limits. It does not recommend funds, it does not forecast NAVs (net asset values) or IRRs (internal rates of return), and it does not simulate allocation changes.